**I saw "Function Health" among Claude's connectors and have never heard of it. What is Function, and what does it test for?**

Function is the lab testing service behind Claude's Function Health connector. It includes 160+ lab tests per year, intended to monitor 1,000+ diseases and to help uncover possible causes of unexplained symptoms. The tests cover your heart, hormones, thyroid, liver, kidneys, toxins, nutrients, inflammation, autoimmunity, immunity and more. The connector is for people who are Function members: it lets them securely see a summary of their lab results in Claude, ask health questions, and access their nutrition plans. On the Claude side, it is available to Pro, Max, and Ultra users in the United States.